The Aurora connector lets a user put several kinds of Consilio lookup to Claude as ordinary requests. A user can ask Claude to find a matter, identifying it either by client or by alpha-code. After that, Claude can list the workspaces inside the matter. Claude can also run a full-text search across documents, which matches against the text of the documents themselves.